Diego, a DevOps contractor for a video game studio, has three AWS values in his terminal: an access key ID, a secret access key and a session token. While scripting a look at one workspace's throughput caps, he found a home for the first two in curl's `--user` option but cannot tell where the third belongs.

For List Workspace Rate Limits on Claude Platform on AWS, the session token travels in its own header, `x-amz-security-token`, next to the key pair used for SigV4 request signing:

```bash
--aws-sigv4 "aws:amz:$AWS_REGION:aws-external-anthropic" \
--user "$AWS_ACCESS_KEY_ID:$AWS_SECRET_ACCESS_KEY" \
-H "x-amz-security-token: $AWS_SESSION_TOKEN"
```

So `AWS_ACCESS_KEY_ID` and `AWS_SECRET_ACCESS_KEY` go into `--user`, and `AWS_SESSION_TOKEN` goes into the header. Diego attaches these lines to his request for `https://aws-external-anthropic.$AWS_REGION.api.aws/v1/organizations/workspaces/$WORKSPACE_ID/rate_limits`, which returns that workspace's rate-limit entries.